Dozens of credentials have piled up at an online auction house, where separate teams use Claude for lot descriptions, bidder emails and catalog search. The administrator looks after them by clicking around in a browser and would prefer to handle the job through an API.

Claude Platform offers that route: Developer API keys can be managed with the Admin API. Two kinds of key are in play, and they do different work. A Developer API key is the secret that each team's code uses to call Claude, and the SDK and the CLI read it from `ANTHROPIC_API_KEY`. An Admin API key manages an organization. The teams keep calling Claude with their Developer API keys, while the administrator turns to the Admin API for key management.